Someone thinking of attending a hackathon alone wonders whether a team formed on the day can place. At Anthropic's Claude Opus 4.8 Build Day hackathon on June 13, 2026, one did: Jake Stevens and Mauricio Pereira met at the event and took third place with Custom Universe, an engine that turns a phone photo into an editable 3D scene. Stevens is a Rochester Institute of Technology (RIT) computer-vision graduate who runs Luminal, a startup focused on speeding up AI models, and the scene builder started as a side project he had wanted to try. Pereira is an MIT robotics graduate who runs Coat Robotics. He brought a problem he knew firsthand: robotics still lacks training data, and building synthetic environments is hard.